**Must I kill the worker process to end a runaway session?**

*I thought the only way to end a session in a self-hosted Claude Managed Agents sandbox was to take down the worker. Is there something more targeted?*

There is. `POST /v1/environments/{environment_id}/work/{work_id}/stop` (beta) asks the worker handling one specific session to shut that session down. You identify the session by its work item ID, the `work_id` in the path.

The call by language:

- Go and C#: `client.Beta.Environments.Work.Stop()`
- Java and Rust: `client.beta().environments().work().stop()`
- PHP: `$client->beta->environments->work->stop()`
- Python, TypeScript and Ruby: `client.beta.environments.work.stop()`
- CLI: `ant beta:environments:work stop`

Send it from your operations tooling, outside the worker host, using your organization API key.